**Saved scheduled tasks and 'Exit and stop tasks' in Claude Code 2.1.329**

Saved scheduled tasks behaved differently after Claude Code 2.1.329 (November 19, 2026). In new signed-in sessions, most tasks that earlier versions had saved needed scheduling again, although `--resume` of a task's own session still ran it. The release also changed the 'Exit and stop tasks' choice: it ended the session's scheduled tasks so that they would not run again on resume. The exception is exiting while Claude is responding.